`request_too_large` is the error type of the Claude API's HTTP 413. It has two causes: a request body over the maximum size, or image data that is too large. Because the error is not retryable, the input has to shrink before the next attempt. Truncate the conversation history, compress or resize images, or split large documents into chunks, depending on what makes the request heavy.